Apple Foundation Models support, delivered by the Claude for Foundation Models Swift package, is in beta on every model. The integration lets an app use Claude through Apple's Foundation Models framework. On the Claude API it is supported through the Messages API, where its status is beta and its coverage is all models. The package targets an API introduced in the OS 27 betas, and APIs might change during the beta.